Estimating a sprint, an engineer on a budgeting app lists the plumbing he expects to need for a new assistant: showing the answer as it arrives, dealing with tools the model uses, and getting organized results into the interface. He asks how much of it his team must build.

Anthropic's Swift package for Apple's Foundation Models framework takes on those three jobs. As Anthropic described it on June 8, 2026, the package handles streaming, tool calls and structured responses back into the app's SwiftUI view. The framework is Apple's native Swift access to models, and the package lets it call Claude. The steps that remain for the developer are adding the package to the project, signing in with an Anthropic API key, and passing typed outputs from Apple's on-device pass into a Claude request.